**New Claude Enterprise admin here. I was asked to define our "spend-governance posture" and I honestly don't know what that covers. What am I deciding?**

The phrase covers three things about how your organization manages Claude Enterprise spend: where the defaults sit (such as the default model and effort caps), how frequently someone reviews spend, and what has to happen before a spend cap is moved. It isn't a matter of picking from a fixed menu. You make two judgment calls. The first is your review frequency. The second is whether some group's spend needs a review of its own in addition to the organization-wide one. Once you can answer those two and state your defaults and your pre-increase check, you have a posture.